**Troubleshooting: a custom skill upload fails with "already exists" or "cannot reuse"**

*Symptom.* You call `client.skills.create` from the Anthropic Python SDK to upload a custom skill, which is a directory of your own expertise for Claude to use, and the error text contains "already exists" or "cannot reuse".

*Cause.* Two custom skills cannot share a display name, and a skill with the name you chose is already in your workspace. Re-running the notebook from the Claude Cookbook tutorial "Building custom Skills for Claude" (October 15, 2025) can trigger this, because it uploads fixed names. "Financial Ratio Analyzer" comes from `custom_skills/analyzing-financial-statements`. "Corporate Brand Guidelines" comes from `custom_skills/applying-brand-guidelines`, and it holds the colors, fonts, layouts, logo rules and professional tone for Excel, PowerPoint and PDF documents.

*Detection.* The tutorial's `create_skill` helper wraps `client.skills.create(display_name=..., files=files_from_dir(path))` and returns a dictionary, with the exception text under `error` on failure:

```python
result = create_skill(client, str(brand_skill_path), "Corporate Brand Guidelines")
if result["success"]:
    brand_skill_id = result["skill_id"]
    print(result["latest_version_id"])
elif "already exists" in str(result["error"]) or "cannot reuse" in str(result["error"]):
    print("A skill with this name already exists.")
```

*Fix.* One option is to delete the existing skill and upload again. The call is `client.skills.delete(skill_id)`, and it removes all of that skill's versions as well. The other option is to keep the old skill and pass a unique `display_name` for the new one.

*Confirming success.* After a clean upload, keep the returned skill ID, since later Messages requests depend on it. The tutorial prints `latest_version_id` as the version for both example skills, and for the financial skill it also prints `created_at`.